**Is there a DataCamp thing I can add to Claude?**

Yes. DataCamp is listed as a plugin in the Claude marketplace, at claude.com/marketplace/plugins/datacamp, where the page has an "Add to Claude" button. The listing sums the plugin up in one line: "DataCamp catalog and team admin for your AI assistant." That tagline names its two halves. The catalog half gives an assistant access to DataCamp's courses, tutorials, projects and exercises without a sign-in. The team admin half, which unlocks after authentication, covers managing groups, members and assignments and running live reports.